**Which Claude Tag settings levels carry an identifier**

Four of the six levels that the Anthropic Terraform provider (public beta) uses to report the origin of a Claude Tag Slack channel's `guest_policy` or `instructions` come with identifiers: `slack_channel` and `slack_parent_channel` hold `slack_channel_id`, `slack_workspace` holds `slack_workspace_id`, and `slack_grid_channel` holds a `slack` block. There is no identifier to read from the remaining two, because their schemas list no attributes. Under `sources.guest_policy` and `sources.instructions` in the `anthropic_beta_claude_tag_slack_channel` data source, those two levels are:

```
default
slack_default
```